**One property or the entire body?**

*I called `message.JSON.ID.Raw()` in the Anthropic Go SDK expecting the full Claude API payload, and all I got was the ID. What did I misread?*

`Raw()` works at the level of a single entry. `message.JSON.ID` is the `JSON` entry for one property that the struct defines, so calling `Raw()` on it yields the raw JSON of that property and nothing more. The method for the complete response is `RawJSON()`, called on the response struct itself. Both return strings:

```go
// message is a response struct, such as the result of client.Messages.New()
whole := message.RawJSON()   // raw JSON of the whole response
id := message.JSON.ID.Raw()  // raw JSON of one defined property
fmt.Println(whole, id)
```

Pick `RawJSON()` when you want everything, and a `JSON` entry's `Raw()` when one defined property is enough.